Aisha's TypeScript agent keeps a variable with the latest ID to roll back to. She notices that it changes whenever a tool finishes, although she has sent no new prompt. Her only test is `message.type === "user"`.

In the TypeScript Claude Agent SDK's file checkpointing, a checkpoint is a prompt that the app sends to start a turn. User messages carrying tool results also have a UUID, and that UUID isn't a checkpoint. With `extraArgs: { "replay-user-messages": null }` set, her prompts come back in the stream as replayed messages, so the `isReplay` field separates them:

```typescript
for await (const message of response) {
  if (message.type === "user" && "isReplay" in message && message.isReplay && message.uuid) {
    safeCheckpoint = message.uuid;
  }
}
```

Here `response` comes from `query()` with `enableFileCheckpointing: true`, and `safeCheckpoint` is the UUID she later passes to `response.rewindFiles()`.